**Can I fire the cache warm-up and the first customer's message at the same moment to save time?**

Send them in sequence. The usual pattern on the Claude API is to make the pre-warm request (`max_tokens: 0`, with a `cache_control` breakpoint on the shared system prompt or tool definitions) when the application starts, or on a scheduled interval, and to send real user requests after it completes. The first user then finds the shared prefix already in the prompt cache.

A pre-warmed entry still has a time-to-live (TTL) like any other. With the default 5-minute cache, a new pre-warm request is needed at least every 5 minutes to keep it warm. For longer gaps between user requests, use the 1-hour cache duration instead.